**The name argument of `/remote-control`**

`/remote-control` and its command-line form `claude remote-control` gained an optional name argument in Claude Code 2.1.69. The name sets a custom session title that is visible in claude.ai/code. With the slash command the name follows directly, while the command-line form takes it through `--name`:

```
/remote-control My Project
```

```bash
claude remote-control --name "My Project"
```